**Refactored from a constructor argument to an env var, and the credential changed**

*Our worker used to pass the Linked billing customer's access token when building the Anthropic SDK client. Now it just exports `ANTHROPIC_AUTH_TOKEN`. Same token, so same behavior, right?*

Not when `ANTHROPIC_API_KEY` is also set in that process. The way the client gets the token decides what it sends:

- Given the token when you build it, the client sends only the token.
- Reading the token from `ANTHROPIC_AUTH_TOKEN`, the client sends the API key instead.

After your refactor, a stray key replaces the customer's OAuth token, the Claude API authenticates the request with the key, and the request isn't confined to that customer. Go back to passing the token at construction, and unset the key. Claude Platform OAuth, including Linked billing, is in beta.